**`usage_report/messages` with `bucket_width=1d`, translated to Python**

This path and query of Claude's legacy Usage and Cost API return a week of daily usage by model:

```
/v1/organizations/usage_report/messages?starting_at=2026-09-01T00:00:00Z&ending_at=2026-09-08T00:00:00Z&group_by[]=model&bucket_width=1d
```

The equivalent in the beta Usage and Cost Analytics API, written with the Anthropic Python SDK, keeps the dates and grouping, renames the bucket parameter, and raises the page size to 1,000 rows. Results are ranked by total tokens rather than sorted by date.

```python
import anthropic

client = anthropic.Anthropic()

rows = client.beta.organization.analytics.usage.list(
    starting_at="2026-09-01T00:00:00Z",
    ending_at="2026-09-08T00:00:00Z",
    time_bucket_width="1d",
    group_by=["model"],
    limit=1000,
)

for row in rows:
    print(f"{row.starting_at} {row.group.model}: {row.usage.total_tokens}")
```